Configuring Claude channel by channel in Slack becomes repetitive once channels multiply and each calls for its own instructions. Code can do that job instead: it can set and review channel and workspace settings and decide which resources Claude reaches in them. The interface for this is the Claude Tag API, named after Claude Tag, the feature in which Claude answers Slack mentions in the thread. Two conditions apply: it is a beta, and it is offered to Claude Enterprise organizations alone.